Left unrestricted, the real value behind a masked credential file can be sent by Claude Code's sandbox proxy to any host the sandbox allows. Each entry should therefore name its own destinations, for example `["api.github.com"]` for the `gh` hosts file. Every destination also has to be permitted by `sandbox.network.allowedDomains`, and port numbers play no part in the match. The array that limits substitution this way is `injectHosts`, an optional field of `mask` entries in `sandbox.credentials.files`.